**Q: We have a service account in our Anthropic organization that shouldn't be in one of our workspaces anymore. Is there an API call to take it out?**

Yes. The Claude API's beta organization API has an endpoint named Remove Workspace From Service Account, which ends a service account's membership in one workspace. Send a DELETE request that names the service account first and the workspace second:

```
DELETE /v1/organizations/service_accounts/{service_account_id}/workspaces/{workspace_id}
```

Authenticate with an OAuth access token that has the `org:admin` scope, because Admin API keys are not accepted here. Two exceptions are worth knowing. An archived workspace returns 400. For the default workspace, deleting an implicit membership returns 200 but changes nothing, and deleting an explicit membership row reverts the account to its implicit `workspace_user` membership.